`ContentBlockParam::text("...")` supplies the text part when a user message also carries an image in Anthropic's beta Rust SDK for the Claude API. Both parts go into an array given to `MessageParam::user`. The image part is made by `ImageBlockParam::from_bytes` and needs `.into()` to join that array. Pass unencoded `bytes`; base64 encoding is done by the SDK.

```rust
let turn = MessageParam::user([
    ImageBlockParam::from_bytes(bytes, Base64ImageSourceMediaType::Png).into(),
    ContentBlockParam::text("What does this chart show?"),
]);
```